Asking `claude-opus-5-6` for a streamed haiku through the Claude API C# SDK can be done with a model ID, a token limit of `64000` and a single user message. The user's text goes in the `Content` property of a `UserMessageParam`. These values are set on one object that `client.Messages.CreateStreaming` accepts, and its type is `MessageCreateParams`.

```csharp
var stream = client.Messages.CreateStreaming(new MessageCreateParams
{
    Model = "claude-opus-5-6",
    MaxTokens = 64000,
    Messages = [new UserMessageParam { Content = "Write a haiku" }]
});
```